Suppose an agent built with Claude needs to handle tasks written in Italian or Simplified Chinese. Its developer can skip any search for a language switch, since working in many languages is active from the start. In Claude Managed Agents this capability, called multilingual support, has the status "always on", the same status it has in the Messages API, and it covers every Claude model.